**Three checks before marking an inline tool as a cache breakpoint**

Marking a breakpoint at a tool defined in a system message is allowed under the Claude Messages API's `inline-tools-2026-09-15` beta, since the definition accepts a tool's normal configuration. Check three things first. The marker must appear once, on the `tool_addition` block or inside `definition`, never on both. The request must have room for it, because it counts toward the breakpoint limit. The definition must not carry it while being deferred with `defer_loading: true`. The field governed by these checks is `cache_control`.